The owner of a small catering company is preparing a slide for her bank and plans to show only the average order value. A handful of large wedding bookings sit among hundreds of office lunches, so that single figure may describe almost none of her customers. The statistical-analysis skill, part of the Data Analyst plugin in Anthropic's knowledge-work-plugins repository, gives Claude a firm rule for this case: "Always report mean and median together for business metrics." The mean is the arithmetic average, and the median is the middle value once the orders are sorted. If the two diverge significantly, the data is skewed and the mean alone is misleading. Her slide would therefore carry both numbers side by side, so that the reader can see whether they agree.